**`/brief daily` in Anthropic's Legal Productivity Plugin**

`/brief daily` is the morning mode of the briefing command in Anthropic's Legal Productivity Plugin.

```
/brief daily
```

It summarizes four kinds of item: contract requests that arrived overnight, compliance questions, upcoming deadlines, and calendar items that need legal preparation. With that summary in hand, counsel can set the order of the day's work according to urgency and deadlines.